When the Claude Desktop app offers **Local** or **Cloud** after you click **New task** or **New**, choose **Cloud** for a job that runs in the cloud. A menu containing **Set up manually** needs that item selected. You reach those buttons from **Scheduled** in the **Code** tab (sidebar, its **More** menu, or the **Your library** tabs), or from claude.ai/code/routines on the web. These steps lead to the **New scheduled task** dialog for Claude Code cloud scheduled tasks, a research preview feature, though a full-page form sometimes appears in its place.